**When one agent is not the right shape for the job**

Picture a migration made of many separate pieces, to be handled by a group of agents one phase after another. In Claude Managed Agents, which is in beta and not present on every platform, this pattern of phased, many-agent work is called dynamic workflows. It comes with a requirement: set a budget on the session, since tokens are spent by every single agent in the run. Write the budget's amount in cents; a $5 budget is "500".